An engineering manager hears that his company's Claude traffic will be monitored for misuse and pictures a stranger reading his team's prompts. He asks whether any person at a vendor would see them.

Anthropic's Enterprise Frontier Safeguards (EFS) includes a guarantee called "no operator human review." Under it, neither Anthropic personnel nor cloud provider personnel access the customer's inputs and outputs. Only automated safety monitoring, the system that looks for patterns of misuse across many requests, can access that data.

The manager should confirm one condition with his infrastructure team: the guarantee applies once EFS is live with the company's own bucket, the storage that the customer brings for inputs and outputs.